A backend developer named Ingrid maintains a document pipeline that uploads files and relies on skills. When it starts misbehaving, she wants to rule out that someone in her organization switched one of those two services off.

The Claude API endpoint `GET /v1/compliance/activities` answers that question. Inside a `ClaudeOrganizationSettingsUpdated` activity, the `updates` array lists each organization setting that changed. Two update types concern her: `files_api_enabled` records that the Files API was turned on or off for the organization, and `skills_api_enabled` records the same for the Skills API. This entry shows the Skills API being turned off:

```json
{
  "type": "skills_api_enabled",
  "current_value": false,
  "previous_value": true
}
```

For both types, `current_value` (after the change) and `previous_value` (before it) are each an optional boolean or null.